Two commands report which versions of `anthropic`, the Claude API's Python SDK, are published on PyPI, the Python package index:

```bash
pip index versions anthropic
curl -s https://pypi.org/pypi/anthropic/json
```

The first asks through pip. The second fetches the package's JSON data, where the published versions appear as the keys under `releases`. Either one is enough for the check, and both need network access.